**Response fields after an image question**

A Claude Messages API response to an image question is a `message` with role `assistant`, and its `content` holds a `text` block, matching the shape of a text-only response. In Anthropic's vision example, `claude-opus-5-6` describes a flat-design sunset illustration. These are selected fields of that response:

```json
{
  "type": "message",
  "role": "assistant",
  "model": "claude-opus-5-6",
  "stop_reason": "end_turn",
  "usage": {"input_tokens": 1030, "output_tokens": 350}
}
```

Those `usage` figures cover one image plus a short question on the way in, and the written description on the way out.